**Q: I'm new to the Claude API. What's the simplest command to see what my organization has spent since September 1, 2026?**

Call the beta Get Cost By Dimension endpoint with only a start time:

```bash
curl -G https://api.anthropic.com/v1/organizations/analytics/cost \
    -H 'anthropic-version: 2026-10-21' \
    -H 'anthropic-beta: analytics-usage-cost-2026-08-24' \
    -H "Authorization: Bearer $ANTHROPIC_API_KEY" \
    -d 'starting_at=2026-09-01T00:00:00Z'
```

The `starting_at` parameter is the inclusive start of the range, written as an RFC 3339 timestamp with a time zone. Because this request sets neither `group_by[]` nor `time_bucket_width`, a single row aggregates the whole range. The key in `ANTHROPIC_API_KEY` must be an API key with the `read:analytics` scope or an Admin API key. Organizations with HIPAA readiness enabled cannot use this endpoint, and their requests return a 400 error.